**How many categories fit in one violation response?**

*Building the dropdown for our Safety Case review tool. Single select or multi?*

Make it a multi-select with a minimum of one and a maximum of four. When you answer a Safety Case through the Safety Cases API (beta) with `determination` set to `violation`, the `policy_categories` field is required and holds one to four policy categories, such as `cyber`. Reviewers should pick only the categories that your organization confirmed in its investigation. Include `other` as a choice too, since that is the value to send when no category fits the violation. Keep `benign` and `undetermined` out of the dropdown, because either one returns a 400 error. The submitted response closes the Safety Case and can't be changed.